# Feedback compared: MBE mode and essay mode in bar-prep-questions

The `/law-student:bar-prep-questions` skill, from the law-student plugin in Anthropic's claude-for-legal repository, has two practice modes. MBE mode is named for the Multistate Bar Examination and covers multiple-choice questions. Essay mode has the student write a bar-style essay. The skill gives Claude different feedback instructions for each.

| | MBE mode | Essay mode |
|---|---|---|
| Timing | After each answer | After the student writes |
| Opening item | The correct choice | Issues spotted, as X of Y |
| Treatment of rules | The rule and its application explain the correct choice | Each issue's rule statement is rated accurate, close or wrong |
| Treatment of errors | Each wrong choice is tied to the rule it tests and why it is wrong here | Missed issues are listed as "points left on the table" |
| Summary line | "Rule to remember," a one-line takeaway | "If this were graded": pass, borderline or not yet, with what to fix |

The essay report also comments on analysis, asking whether the student applied the law or only listed rule and facts, and it marks organization as clear or muddled.

MBE mode looks across questions as well as at each one. Claude is told to tally misses by subject, sub-topic and wrong-answer trap. After a session it should name any pattern, such as several misses on a single sub-topic, and suggest drilling that sub-topic in particular.

Essay mode states a standard for its verdict. In the skill's view, "Bar grading is about competence, not brilliance." An answer that is complete, organized and accurate passes, according to the skill, and a brilliant answer that is incomplete does not.